# Code review: disabling timeouts in a Claude Code wrapper script

**Change under review**

```bash
# Stop "Request timed out" for good
export API_TIMEOUT_MS=0
```

**Comment 1: the code comment overpromises.** `Request timed out` means the API didn't respond before the connection deadline. Claude Code's request timeout is 10 minutes by default, `API_TIMEOUT_MS` controls it, and `0` does switch it off. Two other limits stay on, though: the first-byte deadline, which bounds the wait for a streaming response to begin, and the body idle timeout, which ends a request when no data arrives. A streaming request remains subject to whichever of these apply to the connection.

**Comment 2: non-streaming requests gain nothing.** A non-streaming attempt uses `API_TIMEOUT_MS` only when the value is positive. Otherwise it gets 300 seconds in a local session, so with `0` it can still finish with `Request timed out`. A very large value doesn't remove the bound either. The attempt stops at the request timeout or the body idle timeout, whichever arrives first, and where the body idle timeout runs it defaults to 5 to 6 minutes without a response, regardless of `API_TIMEOUT_MS`.

**Comment 3: older installs need care.** If a teammate finds that every request fails with `Request timed out` after this change, have them check their version:

```bash
claude --version
```

On anything before v2.1.305, the fix is to update Claude Code or give the variable a positive value.

**Requested change.** Correct the comment, and either make sure everyone runs v2.1.305 or later or use a positive number of milliseconds.